**The workspace ID setting and when it is optional**

`ANTHROPIC_GOOGLE_CLOUD_WORKSPACE_ID` tells the beta SDK client for Claude Models on Google Cloud (Anthropic managed) which workspace to use.

```bash
export ANTHROPIC_GOOGLE_CLOUD_WORKSPACE_ID="wrkspc_01AbCdEf23GhIj"
```

Unlike the location, this setting has no default: leaving the workspace ID unset makes the client raise an error, unless you set the base URL. Organization-level routes under `/v1/organizations/`, user profile routes under `/v1/user_profiles`, and routes under `/v1/compliance/` don't need a workspace ID.